**Bucket file or API: which one always explains a Safety Case close?**

*Q: Our tooling reads everything straight from S3, and I'd like to avoid a second integration. Can the bucket alone always tell me why a case ended?*

Not always. Under Enterprise Frontier Safeguards (beta), the Safety Case file in `review-cases/` shows `status.type` as `closed`, but its `status.reason` field may be `null`, which says nothing about the cause. That happens even in cases where Anthropic has the response your team wrote.

The Safety Cases API fills the gap: on Claude Platform, it always returns a reason for a closed Safety Case. You can keep S3 as the main path, accept `status.reason.type` of `responded` as confirmation of receipt, and read the case through the API only when the file's reason is `null`.